A newly hired staff accountant named Yuki has her walkthrough notes and templates in a folder that Claude can access through the Claude desktop app. She is stuck on wording: her manager expects a written description of the process, a table of risks and controls, a diagram, and a list of weak spots.

One prompt in Claude Cowork requests all of this SOX controls documentation:

```
Here's how this process runs. Write the process narrative in our standard format, build the risk and control matrix mapping each risk to its control, owner, and frequency, and draw the flowchart. Flag any step where a control looks missing or a segregation of duties issue shows up.
```

The prompt names three outputs, states that each risk maps to a control, owner and frequency, and asks Claude to flag two kinds of problem. It works with or without the Finance plugin.